**What the "Requests" tab displays**

The "Requests" tab in Claude's Organization settings > Plugins & skills (Team and Enterprise plans) lists skill and plugin submissions to the organization library. Each request shows who submitted it, whether it is a skill or a plugin, its security scan result, and its status. Opening a request reveals how the item will be offered, the scan result, and every file. An update also shows what changed since the currently published version. If possible duplicates exist, up to three appear, each with a reason and a link.